**The company newsletter guide in Anthropic's internal-comms skill**

Skills are folders of instructions, scripts and resources that Claude loads dynamically to improve performance on specialized tasks. Anthropic keeps its implementation of them in the anthropics/skills repository on GitHub. One file there, `skills/internal-comms/examples/company-newsletter.md`, belongs to the internal-comms skill and tells Claude how to write a company-wide newsletter update. The newsletter summarizes a company's past week or month, and its intended readers are the entire company.

Length and delivery come first. The guide puts the target at "maybe ~20-25 bullet points", a rough figure. It explains that the update will be sent via Slack and email, and it asks Claude to make the text easy to consume in those two channels.

The guide then describes three attributes that a newsletter ideally has. The first is brevity: bullets are short and to the point, and each should probably run no longer than about 1-2 sentences. The second is voice. Claude is told to write as part of the company and to use "we", so that many of the bullets say "we did this" or "we did that".

The third attribute is an abundance of links that highlight significant things that have happened in the company. The guide names Google Drive documents that are very relevant and prominent Slack messages, meaning those posted in announce channels and those from executives. It adds, more tentatively, that the newsletter might perhaps reference emails that went company-wide.